**What Zoom's revoke endpoint invalidates**

Zoom's revoke endpoint, `https://zoom.us/oauth/revoke`, cancels more than the access token passed to it. According to the token-lifecycle guide in the partner-built Zoom plugin (anthropics/knowledge-work-plugins), the access token, which authenticates API requests, and the refresh token, which obtains new access tokens, both become invalid immediately. From then on, every API request made with the revoked token returns 401.